Managing a Subtotal account from Claude covers product groups, webhooks, flows, Link tokens, team invites and connections, and tool names correspond to each. Product groups have `create_product_group` and `delete_product_group`, and webhooks have `create_webhook` and `delete_webhook`. The remaining names in this group are `create_flow`, `create_link_token`, `invite_team_member`, `disconnect_connection` and `delete_simulated_connection`. These nine tools are part of the Claude marketplace plugin Subtotal: For Brands.